Before adding anything new to Claude, Tobias, a freelance web developer who tinkers with games on weekends, likes to know what it consists of and whether it talks to an outside address. He is looking at a game-making plugin and wants both answers.

The Godot Game Design plugin in the Claude marketplace lists two parts under "What's included". The first is Pagespool Game Builder for Godot, which connects to `api.pagespool.com`. The second is named `godot-game-design`, and it is meant for requests about games, mechanics and scripts made with Godot or GDScript, for questions about doing or fixing something in a Godot project, and for pasted GDScript or Godot errors.

Tobias therefore has his answer: the plugin has two components, and the outside address named in the listing, `api.pagespool.com`, belongs to Pagespool Game Builder for Godot.